**Q: Once Anthropic approves a company for Enterprise Frontier Safeguards, that's permanent, isn't it? Asking because our page no longer looks approved.**

An approval can end. On the application's page in Anthropic's Verification Portal, **Not eligible yet** covers two cases: an Enterprise Frontier Safeguards (EFS, in beta) application that Anthropic didn't approve, and an approval that ended. A company that was approved earlier through its vendor's link can therefore see that status later.

If that's your status, read the page for timing. When it says when you can apply again, wait until then and click **Apply again**. When it gives no such time, click **Contact support** instead.